A consultant setting up laptops for a small research team has a secret key for Anthropic's API and searches the Admin Console for a place to paste it. No such field turns up.

In Claude Desktop on 3P, the key belongs in `inferenceAnthropicApiKey`, a string setting shown in the app as **Claude API key** and available since version 1.8089.0. It holds the key for the Claude API, and it is not available in the Admin Console. The consultant can set it in an MDM profile or the local configuration file, or return it from a bootstrap server, which delivers configuration values to the app.

If the team would rather sign in with a browser or get credentials from a helper script, the consultant changes the **Credential kind** setting, `inferenceCredentialKind`, instead of supplying a key.